**Cache read percentages across Claude models**

Prompt cache reads are priced as a share of a model's base input price, and the share is model-specific. Claude Haiku 5.5 charges 10%. Claude Opus 5.6, Claude Opus 5.5, Claude Sonnet 5.6, and Claude Sonnet 5.5 charge 5%. Claude Fable 5.2, Claude Fable 5.1, Claude Mythos 5.2, and Claude Mythos 5.1 charge 2.5%. No single percentage describes every Claude model.